**The `citations` parameter for PDFs on Amazon Bedrock**

`"citations": {"enabled": True}` is the single parameter that turns on citations for a PDF sent to Claude through Amazon Bedrock. It belongs in the document dictionary, the Python structure that describes the PDF in a user message. Once it is present, Claude tracks where it finds information and adds citation data to its response. In this example, `file_bytes` holds the PDF's contents.

```python
{
    "document": {
        "format": "pdf",
        "name": "earth",
        "source": {"bytes": file_bytes},
        "citations": {"enabled": True}
    }
}
```